**We give every customer their own workspace so their custom Skills stay apart, and we've passed 800 customers. Will we hit a ceiling?**

Yes, fairly soon. A Claude Platform organization can have up to 1,000 workspaces by default. That number matters for your design because the workspace is the isolation boundary for custom Agent Skills (the Skill bundles you upload through the Skills API), and one workspace per tenant is the recommended layout for a multitenant platform.

The 1,000 figure is a default. If tenant isolation requires more workspaces, contact your account team. Placing two customers in one workspace would drop the isolation between them, since any API key with access to a workspace can read, use and delete every custom Skill in it.